The minimal flow in the Zoom plugin's "Meeting + Webhooks + OAuth Refresh Orchestration" guide (a reference in the partner-built Claude plugin) runs as follows:

```text
client request
  -> TokenBroker.getToken()
  -> POST /v2/users/{userId}/meetings
  -> persist meeting + idempotency key
  -> Zoom sends webhooks to your ingress
  -> verify signature
  -> enqueue event
  -> projection worker updates meeting state
```

`TokenBroker` is the component that caches access tokens. After the meeting is created and stored with its idempotency key, the remaining steps process Zoom's webhooks and end with a worker updating meeting state.